**A job too big for one agent's context**

Some jobs overflow what a single agent can keep in context, and others repeat one step over a long list of files or items. Claude Code handles both cases with a dynamic workflow, a script that coordinates many subagents (workers that Claude spawns). Starting one takes a plain-language request such as "use a workflow to ..." followed by the task. Claude authors the JavaScript and launches the run, so no hand-written script is needed from you. All paid plans include the feature, although Pro users enable it first in `/config`.